Read AI, an AI meeting notetaker that connects to Claude, has 15 tools named in its Claude marketplace listing. Six of them are meeting-related, and the other nine concern folders. The meeting-related tools are these:

```
get_meeting_by_id
list_meetings
create_meeting_agent
search_meeting_agent
share_meeting_report
open_microphone_recorder
```

Two of the six names refer to a meeting agent, and one refers to a microphone recorder.